**Our Claude Managed Agents jobs run overnight and nobody is waiting on them. How do I switch them to batch mode to get the Batch API discount?**

You can't, because Claude Managed Agents has no batch mode. Sessions are stateful and interactive, so the Batch API discount, which is a Messages API pricing modifier, doesn't apply to them, however relaxed your deadline is.

Prompt caching still helps: its multipliers apply to Claude Managed Agents sessions exactly as they do elsewhere, so repeated context gets cheaper. For non-time-sensitive work that doesn't need a session at all, the Batch API itself is the way to get that discount.